Nine days ago, a climbing-gym membership app swapped the icon on its live Claude-account login, and approval hasn't arrived. A teammate proposes tweaking the app's name too, hoping to reset the clock.

That won't buy time. On a live Sign in with Claude (beta) OAuth app, a new name, logo, or homepage saves immediately and sends the app back to review. People can usually still sign in during that period, though they see the homepage's hostname where the app's name and logo would be.

The limit is 14 days. If Anthropic declines the change, or hasn't approved it by then, only test users can sign in, and a second change doesn't restart the count. A changed homepage hostname is stricter, limiting sign-in to test users until approval. Organizations that Anthropic invoices are an exception: their changes need no review.